Every Friday, a business development rep tells her manager who went into outreach that week and how many Apollo.io credits it took. She would rather not rebuild those numbers from memory.

When she loads leads with `/apollo:sequence-load`, a skill in the Apollo plugin for Claude Code and Cowork, the seventh step hands her the figures. After enrollment, the skill has Claude show a summary headed "Sequence loaded successfully" with four fields:

```
| Field | Value |
|---|---|
| Sequence | [Name] |
| Contacts added | [count] |
| Sending from | [email address] |
| Credits used | [count] |
```

Below it comes a second table, labeled "Contacts enrolled:", with columns for Name, Title, Company and Email. The first table gives her the sequence name, the number of contacts added, the sending address and the credits used. The second lists the individual people, so both of her manager's questions are answered.